**Helm or Docker Compose for a Claude Enterprise MCP tunnel? I can't tell which one I'm supposed to pick.**

Let the place where the tunnel stack will run decide. The stack is the set of Anthropic containers that connects claude.ai to your private Model Context Protocol (MCP) servers, and it has two setup paths:

- **Helm** deploys it on Kubernetes.
- **Docker Compose** deploys it on a Linux host.

In both cases an Owner creates the tunnel and its tokens under **Organization settings > Tunnels** in claude.ai, your infrastructure team runs the stack with those tokens, and the Owner adds a connector. Each path includes testing a tool call. Run that test from Claude, because only Claude can send requests to the tunnel domain.